**Flag glossary for the MCP tunnels `setup` binary**

MCP tunnels on Claude Platform are in research preview. Their setup component provisions and renews a tunnel's credentials. `setup init` accepts five flags and `setup renew-cert` accepts three. Two flags are shared, which makes six entries, listed alphabetically.

**`--api-url`** (`init` only). The Claude API base URL. It is required, and the environment variable `API_URL` can supply it.

**`--cert-duration`** (both commands). How long the server certificate being issued stays valid. Left unset, the period is `2160h`, which is 90 days.

**`--output`** (both commands). The destination that the command writes to, as `dir:/path` or `k8s-secret:NAME`. It is required unless the command runs in a Kubernetes pod.

**`--renew-before`** (`renew-cert` only). A threshold on remaining validity: when the existing certificate has more than this duration left, renewal is skipped. The default of `0` means that every run issues a certificate. With `--renew-before=720h`, the command is a no-op while more than 30 days remain, which makes it safe on a fixed schedule.

**`--token-version`** (`init` only). A change-detection string with no default. Re-running `setup init` with a value that differs from the previous one rotates the tunnel token. The Helm chart and the Compose example both begin at `1`.

**`--tunnel-id`** (`init` only). The `tnl_...` ID of a tunnel to attach to, also read from `TUNNEL_ID`. It is optional.

Grouped by command:

| Command | Flags |
| --- | --- |
| `setup init` | `--api-url`, `--tunnel-id`, `--output`, `--cert-duration`, `--token-version` |
| `setup renew-cert` | `--output`, `--cert-duration`, `--renew-before` |